A release engineer creates the folder `.claude/skills/deploy<staging>/` for a Claude Code skill, and the skill never loads. Its instructions are fine. The angle brackets are the cause, because `<` and `>` are among the characters Claude Code refuses in names. When Claude Code refuses the directory or file name of a skill or custom command, that skill or command doesn't load at all.

The fix is to rename the folder or file without those characters. Renaming the folder to `deploy-staging` gives him `/deploy-staging`.

Plugins are the exception. If the refused characters are only in the name of a folder in a plugin's `skills/` directory, or in its manifest's `skills` paths, the skill still loads. Claude Code turns those characters into hyphens in the command name, so he would type the command with hyphens in their place.